To start or stop the camera in a Zoom Video SDK for Web app, code calls `startVideo()` or `stopVideo()`. Moving to a different camera takes `switchCamera(deviceId)`. Attaching a particular user's video takes `attachVideo(userId, quality)`, and detaching it takes `detachVideo(userId)`. All five methods sit on one object, the Stream, which the Zoom plugin's singleton hierarchy guide reaches through `client.getMediaStream()` on the `VideoClient`.

```javascript
const stream = client.getMediaStream();
await stream.startVideo();
await stream.switchCamera(deviceId);
await stream.stopVideo();
```